After every edit an assistant makes to her booking site, a yoga studio owner reloads the page herself and clicks around to see whether anything broke. The Code tab of the Claude Desktop app does this checking through auto-verify, controlled by the `autoVerify` setting. When it is enabled, Claude verifies its code changes after editing files: it takes screenshots, checks for errors, and confirms that the changes work before it completes its response. She doesn't have to switch anything on, because auto-verify is on by default. If she asks Claude to move the signup button, the check happens as part of that same response. The behavior can be turned off per project in `.claude/launch.json`, the file that holds the preview server configuration.